The finance team at a podcast network asks for an end-of-quarter job: lower the spending cap for Claude in Slack, remove configurations that finished shows no longer use, and unlink a Slack workspace left over from a cancelled series. The developer would like it all to run unattended.

The Claude Tag API manages Claude Tag in Slack, as a beta for Claude Enterprise organizations only, but these three tasks are outside it. Each stays in claude.ai:

* Managing Claude Tag spend limits
* Deleting a Claude Tag Bundle
* Connecting or disconnecting a Slack workspace or an Enterprise Grid

A key with more scopes doesn't change this. `write:claude_tag` covers every `POST` and `DELETE` endpoint that the API has, and these tasks aren't among them. The job can read the current state with `read:claude_tag` and hand a person a checklist to carry out in claude.ai.